Nobody at the cinema chain ever told Claude where the login addresses are, so the developer of its showtime-planning tool wonders where Claude gets them, and why connecting fails.

For an MCP server's connector in Claude Enterprise, Claude by default discovers the OAuth URLs by reading two metadata documents: the authorization server's metadata and the MCP server's `/.well-known/oauth-protected-resource`.

This default fails in two cases:

- The authorization server is private and lists internal hostnames, which is usual for a private server.
- The authorization server is public, but its source-IP allowlist blocks Anthropic's outbound IP addresses.

The developer opens the metadata and finds internal names such as `sso.example.corp`, which matches the first case. In either case the remedy is to route the authorization server through the MCP tunnel and choose one of two methods, Tunnel OAuth configuration or split metadata.